# Decision guide: questions to settle before writing an `anthropic_beta_workspace` block

The Anthropic Terraform provider (public beta) offers `anthropic_beta_workspace` for workspaces that use arguments still in beta. Some choices cannot be reversed, so settle them first.

**Is the workspace already managed as `anthropic_workspace`?** If so, move it. Give the old address a `removed` block containing `lifecycle { destroy = false }` and give the new address an `import` block. On Terraform versions before 1.7, use `terraform state rm` for the old address and `terraform import` for the new one.

**Which arguments will you set?** `name` is the single required one. The optional ones are `betas`, `data_residency`, `deletion_protection`, `display_color`, `external_key_id`, `inference_data_privacy`, `tags` and `user_profile_id`. Choose `tags` keys that do not begin with `anthropic`. `display_color` takes the hex code that represents the workspace in the Anthropic Console.

**Will the workspace use a customer-managed encryption key (CMEK)?** If so, CMEK must be enabled for your organization. Create the key configuration with the External Keys API and put its ID in `external_key_id`, after which the workspace's stored data is encrypted with that key. You cannot detach or swap the key afterwards. Key material is rotated in your cloud KMS while the ID stays the same.

**Will it have a user profile?** Setting `user_profile_id` obliges every inference request through the workspace to name that profile; requests naming another profile or none are rejected by the API. There is no later removal or replacement, and deleting the profile is impossible until all workspaces that have it are archived.

**Will it have both?** The workspace and its key must share the same user profile, or neither may have one.